Tomás, an IT administrator at a school district, inherited a project that lets Claude answer questions about district policies. The previous developer converted each policy passage into a long list of numbers and pasted the lists into a spreadsheet. Tomás needs a proper place to keep them and a way to find which one best matches a question.

The tool for this is a vector database, a specialized database optimized for storing, comparing and searching through long lists of numbers. Those lists are embeddings, the numerical form of text chunks. In a retrieval-augmented generation (RAG) pipeline, which supplies Claude with text relevant to a question, the chunk embeddings are normalized to a magnitude of 1.0 and then stored in the vector database ahead of time. When a question arrives, the application asks that database for the stored embedding closest to the question's embedding.